`client.beta.sessions.create` starts a Claude Managed Agents session in the Anthropic Python SDK's beta surface. It takes an `environment_id`, an `agent` reference made of `type`, `id` and `version`, and a `title`. The environment comes first, from `client.beta.environments.create`, here configured as a cloud environment with limited networking. The variable `agent` is an agent created earlier with `client.beta.agents.create`.

```python
env = client.beta.environments.create(
    name="cookbook-mongodb-notes-env",
    config={"type": "cloud", "networking": {"type": "limited"}},
)
session = client.beta.sessions.create(
    environment_id=env.id,
    agent={"type": "agent", "id": agent.id, "version": agent.version},
    title="MongoDB notes (host-side custom tool)",
)
```